The Keycloak tests for a self-hosted Claude Managed Agents deployment's workload authorization grants are rerun as a complete set. When one fails, fix the check that failed and repeat every test. Any upgrade also calls for a repeat, scheduled while no agent works. The timing matters because each test change can stop any agent, with one exception: removing a role from the test agent's user.